**Q: Is the medical necessity check in the anthropics/healthcare prior auth skill just pass or fail for each criterion?**

A: There are three outcomes rather than two. In Step 5 of the Prior Authorization Review skill's Intake & Assessment subskill, Claude searches the extracted clinical data for evidence supporting each coverage criterion, assigns MET, NOT_MET or INSUFFICIENT, and documents the specific evidence and a confidence. The skill's example record has six fields, and `evidence` is a list:

```python
{
    "criterion_number": 1,
    "criterion_text": "Imaging findings suggest need for tissue diagnosis",
    "status": "MET",
    "evidence": [
        "1.2cm RUL nodule on CT",
        "Growth from 8mm to 12mm over 6 months",
        "PET-CT SUV max 4.2 (metabolically active)"
    ],
    "notes": "Growth pattern highly suspicious for malignancy",
    "confidence": 95
}
```